**Is there a special test mode for the Compliance API Activity Feed, or a separate flow for test orgs?**

Test organizations go through the same enablement process as production ones. If the Activity Feed is all you want to try, you can skip Claude Enterprise entirely. An organization admin enables the Compliance API on an eligible standalone Claude Console test organization, creates a new Admin API key, and queries the feed with it. Check eligibility by opening the Compliance page at `platform.claude.com/data-controls/compliance` in that organization. A page-not-found error, or a page without the **Compliance API** section, tells you the organization is not eligible for self-service enablement.